**Testing status for apps with invoiced billing**

Testing is the status in which every new Linked billing app begins, including an app owned by an organization with invoiced billing (Anthropic invoices its API usage, and it buys no prepaid credits). Linked billing belongs to the Claude Platform OAuth beta. During testing, only people on the app's **Test users** list can link their organizations, and each of them must set a monthly spend cap of $50 USD or less. Invoiced billing waives neither rule.